On a newly set up machine, Farida runs `claude plugin install ...` to get an add-on and the terminal answers `claude: command not found`. She starts rechecking the add-on's name and the order of the words, convinced that she mistyped the install line.

The plugin command isn't the cause. This message means that the shell couldn't find Claude Code's `claude` binary at all, so changing the plugin name or arguments won't help. On Windows the same problem reads `'claude' is not recognized as the name of a cmdlet` or `'claude' is not recognized as an internal or external command`. Farida needs to verify her PATH, the list of locations the shell searches for programs, and then retry the plugin command:

```shell
claude plugin install <plugin>@<marketplace>
```